Claude Code Action begins its work with trigger detection. It listens on GitHub for two kinds of event: a comment that contains the trigger phrase, or the assignment of an issue to a specific user. The trigger phrase defaults to `@claude`. In the documentation of anthropics/claude-code-action, trigger detection is the first of five steps describing how the action works.